A vendor manager at an investment bank is reading about AI research tools and wants to know whether a young company thought about record-keeping and oversight early or bolted it on later. Kepler, which builds the Kepler Finance research platform with Claude as its reasoning layer, took the early route. According to Anthropic's April 30, 2026 article on how Kepler builds with Claude, financial institutions require compliance infrastructure before they engage, so Kepler built three things into its platform from the start: full audit logging, siloed customer environments, and end-to-end provenance. Provenance here means that a figure can be traced to where it came from; in Kepler Finance an analyst can click a number and see its exact line item highlighted in the source document.